**Troubleshooting the Pydantic note-saving chatbot (Claude API, Python SDK)**

This entry covers "Note-saving tool with Pydantic and Anthropic tool use", a Claude Cookbook recipe published April 12, 2024. It demonstrates validated, type-safe tools: Claude supplies input for a client-side `save_note` tool, and Pydantic models check that input against the expected schema.

**Imports or names are missing.** Compare the environment with the recipe's setup, which installs three things, including the `pydantic[email]` extra:

```python
%pip install anthropic pydantic 'pydantic[email]'

from anthropic import Anthropic
from pydantic import BaseModel, EmailStr, Field

client = Anthropic()
MODEL_NAME = "claude-opus-5-5"
```

**The tool never ran.** Print `message.stop_reason`, where `message` is the first response from `client.messages.create`. The tool branch is entered only when the value is `"tool_use"`. For any other stop reason the code skips the tool and treats that first message as the final response.

```python
if message.stop_reason == "tool_use":
    tool_use = next(block for block in message.content if block.type == "tool_use")
    tool_name = tool_use.name
    tool_input = tool_use.input
    # validate, run the tool, send the result in a second request
else:
    response = message
```

**The tool name or input is read from the wrong block.** `message.content` is a list of blocks, and in the recipe's test output a text block came before the tool call. Select the call by `block.type == "tool_use"`, then read its `name`, `input` and `id`.

**`final_response` is None.** The recipe extracts the reply from a Messages API response like this:

```python
final_response = next(
    (block.text for block in response.content if hasattr(block, "text")),
    None,
)
```

None is the fallback when no block in `response.content` has a `text` attribute, so print `response.content` to see which blocks arrived. When several blocks have text, only the first is returned.